`create()`, `retrieve()` and `resultsStream()` are the three methods on `$client->messages->batches` that carry a message batch (a group of Claude API requests submitted together) from start to finish in the Claude PHP SDK. `create(requests: [...])` submits the batch. `retrieve($batch->id)` is polled until `processingStatus === 'ended'`. `resultsStream($batch->id)` then yields the result entries.

```php
$batch = $client->messages->batches->create(requests: $requests);

while ($client->messages->batches->retrieve($batch->id)->processingStatus !== 'ended') {
    sleep(30);
}

foreach ($client->messages->batches->resultsStream($batch->id) as $entry) {
    echo $entry->customID, ': ', $entry->result->type, "\n";
}
```